The `write` and `edit` tools in a self-hosted Claude Managed Agents sandbox (beta) modify only the local copy of a memory file. They are the same file tools the agent uses in its working directory, and the worker opens the memory store directories to them. Edits reach the store later, at the worker's next sync. A sync moves data both ways: memories that changed in the store are written to disk, and files the agent changed are uploaded.